`/privacy-legal:dsar-response` is the command that invokes the dsar-response skill in Anthropic's privacy-legal plugin. The user follows it with the pasted request email or a description of the request:

```
/privacy-legal:dsar-response
[paste the request email]
```

The skill is intended for when a Data Subject Access Request (DSAR) comes in, when the user pastes an access, deletion, portability or correction request, or when the user says "DSAR came in", "access request", "right to be forgotten" or "someone wants their data".